# Design note: how Claude Code's screen reader mode changes the interface

Screen reader mode, offered in Claude Code CLI 2.1.181 and later, follows one principle: the interface goes back to basic terminal behavior. Text is plain and sequential, labels and cues are added, and visual embellishments are dropped. Two parts of the interface show the principle at work.

## Output

Spinners, progress animations and in-place redraws all change what is on screen at a fixed position. In screen reader mode each of them becomes ordinary text that reads in order. Characters that exist only for decoration, box-drawing lines being one example, are taken out.

## Input

A menu that is operated by moving a highlight with the arrow keys is replaced by a numbered list. The user hears every option as its own numbered line, then types the number of the chosen option and presses Enter. Yes-or-no prompts take a single letter, `y` or `n`, followed by Enter.

## Summary of the changes

| Interface element | In screen reader mode |
|---|---|
| Spinner or progress animation | Plain text, read in order |
| In-place redraw | Plain text, read in order |
| Box-drawing lines and similar decoration | Removed |
| Arrow-key menu | Numbered list: type a number, press Enter |
| Yes-or-no prompt | Type `y` or `n`, press Enter |